# Troubleshooting: every call to Claude Mythos 5.2 fails

**What you see.** After a switch to Claude Mythos 5.2 on the Claude API, no request succeeds. Work from the status code and message.

**A 404.** Look for a typo in the model ID. A valid ID has a form like `claude-opus-5-6`.

**A 400, whatever the body contains.** Check the organization's data retention setting. When it is zero data retention (ZDR) or any period below 30 days, all requests to Claude Mythos 5/5.1/5.2 and Claude Fable 5/5.1/5.2 return a 400, as do requests to Claude Opus 5.6 unless the organization is authorized. Rewriting the payload will not help, since the payload is not at fault. Move to a model that lacks the requirement, for example `claude-opus-5-5`, unless you decide to turn retention on.

**A 400 saying `does not support tool types: computer_20251124`.** Claude Mythos 5.2 and Claude Fable 5.2 reject that computer use tool everywhere except Amazon Bedrock. Claude Opus 5.6 and Claude Sonnet 5.6 reject it too, and Claude Opus 5.5 does so on the Claude API. Replace the definition with the one below, which takes no beta header, `name` or display size, and update the agent loop for member tool calls.

```json
{"type": "computer_toolset_20260801"}
```

**A 400 on a conversation that opens with `assistant`.** The first entry in `messages` must have role `user`.

**Will retrying fix it?** A 400 or 404 is not retryable. The Anthropic SDKs retry 429 and 5xx errors by themselves (default `max_retries=2`), and `max_retries` is the setting to change for a different retry count.